**`FunctionTool.from_defaults` in LlamaIndex**

`FunctionTool.from_defaults`, available from `llama_index.core.tools`, wraps a plain Python function as a tool for an agent. The Claude Cookbook's LlamaIndex ReAct agent tutorial (March 2024) uses it for calculator tools that a Claude-backed agent calls. The function is passed through the `fn` argument. In the tutorial, each wrapped function has type hints and a docstring, as `add` does here:

```python
from llama_index.core.tools import FunctionTool

def add(a: int, b: int) -> int:
    """Add two integers and returns the result integer"""
    return a + b

add_tool = FunctionTool.from_defaults(fn=add)
```